**"`plugin eval` is currently unavailable"**

When `claude plugin eval` or `claude plugin eval init` exits 1 with this message, Anthropic has switched the command off server-side. Nothing on your machine turns it back on. If your Claude Code build is already current, try again later after running `claude update` once more. A different message, "`plugin eval` is currently in early access", means the build is older than v2.1.269.